**Q: When the Claude Cookbook "Tool evaluation" notebook finishes, what numbers do I get at the top of the report?**

The Evaluation Report starts with a Summary of four metrics: Accuracy, Average Task Duration, Average Tool Calls per Task, and Total Tool Calls. Accuracy appears as correct tasks over total tasks with a percentage, and duration is given in seconds. This Python notebook, published September 10, 2025, has an agent with access to your tools attempt each task in an XML evaluation file. Its `run_evaluation` function fills in this header:

```python
REPORT_HEADER = """
# Evaluation Report

## Summary

- **Accuracy**: {correct}/{total} ({accuracy:.1f}%)
- **Average Task Duration**: {average_duration_s:.2f}s
- **Average Tool Calls per Task**: {average_tool_calls:.2f}
- **Total Tool Calls**: {total_tool_calls}

---
"""
```

Per-task entries follow the Summary.